**Before removing the connector a third time**

Twice now, a developer at a film post-production studio has asked an Owner to remove and re-add the connector for a render-queue MCP server. Each time he signs in and approves access, and claude.ai still doesn't show the connector as connected. The server is reached through an MCP tunnel in Claude Enterprise.

Guessing has a cost, because each member has to connect again after a connector is removed. A working OAuth sign-in ends with the connector shown as connected. When that status is missing, the next step is to find the symptom in the sign-in troubleshooting entries for Claude Enterprise MCP tunnels.

He notes exactly what he saw during the attempt and matches it to an entry. If the fault is a wrong **Tunnel OAuth configuration** value, removal is the fix, since those values can't be changed after the connector is added.